Order matters when a team decommissions a GitHub Actions integration built on Claude Platform's Workload Identity Federation (WIF). The identity provider registration (the issuer) and the non-human identity (the service account) cannot be retired while a live rule depends on them, and the Admin API answers such an attempt with `400`. The federation rule therefore goes first, as in this Python SDK sequence:

```python
import anthropic

client = anthropic.Anthropic()

client.organization.federation.rules.archive("fdrl_01ABCDEFabcdef0123456789XY")
client.organization.federation.issuers.archive("fdis_01ABCDEFabcdef0123456789XY")
client.organization.service_accounts.archive("svac_01ABCDEFabcdef0123456789XY")
```